A developer at a payroll-helpdesk vendor is onboarding business customers and needs Anthropic's eligibility file, but isn't sure which organization to fetch it from. The helpdesk's Claude traffic runs on Claude Models on Google Cloud (Anthropic managed).

The file is the eligibility list for Enterprise Frontier Safeguards (EFS). Eligibility list calls are among the calls that onboard a customer. On Claude Models on Google Cloud (Anthropic managed), and equally on Claude Platform on AWS, there are two ways to get it:

1. Download it with the API from a Claude Platform organization. That organization must be approved to offer EFS and must have accepted the EFS terms.
2. Have the Anthropic account team send the file.

If the vendor has no Claude Platform organization that meets both conditions, the developer asks the account team.